Deji teaches a game design course at a community college. A student has suggested a Claude add-on that brings real landscapes into game projects, and before recommending it to the class, Deji wants to know what comes in the package and whether any part of it reaches an outside address.

The add-on is 3D Terrain Design for Games, a plugin on the Claude marketplace that provides the landscape of a named real mountain, island or canyon for Unity, Unreal Engine or Godot. Its listing shows two components under "What's included."

The first is Pagespool for 3D Terrain, which connects to `api.pagespool.com`. That is the address Deji was asking about. The second is `3d-terrain-design-for-games`, which is meant for cases such as someone needing the landscape, terrain or heightmap of a real place for a game.